**`FileChanged` hook in Claude Code**

`FileChanged` is a Claude Code hook event that runs a hook when a specific file changes on disk, regardless of what wrote to it. Its matcher does not filter on tool names as the tool events do. It holds literal filenames to watch. The following value watches two files, `.envrc` and `.env`:

```json
"matcher": ".envrc|.env"
```